**Which Plintify skill fits the task? A decision guide**

Plintify is a plugin for Claude that deals with Italian construction paperwork. These questions help match a job to part of the plugin, going by its marketplace listing.

**Is the document within the plugin's stated scope?** According to the listing, Plintify handles site closure, the cronoprogramma (works schedule), the verbale dei nuovi prezzi (new-prices report), POS, SAL, the capitolato (specifications), the computo metrico (bill of quantities) drawn from project papers, and PriMus computi in XPWE format.

**Are you writing special tender specifications?** Choose `capitolato`. The skill approaches the capitolato speciale d'appalto from the designer's side. It covers the contract schema and the capitolato in two parts set out in Allegato I.7, art. 32, of D.Lgs. 36/2023, and it addresses every item of the price list (elenco prezzi).

**Is the site being closed?** Turn to `chiusura-cantiere`. It follows the closure checklist kept by the contractor and the direttore dei lavori, the works director. Every document gets its own row, for instance the declarations of conformity for building systems (impianti) or the agibilità together with its attachments.

**Does the job depend on the firm's own data?** The relevant skill is `dati-dello-studio`, which explains how to read a firm's data. It applies when Plintify is connected to Claude, because tools for reading that data are then present. They include `elenca_documenti`, `cerca_nei_documenti` and `leggi_documento` for documents, and `elenca_fonti_di_prezzo` and `cerca_voci_di_prezzo` for price sources and price items.